**What goes at the very back of a report built with Anthropic's initiating-coverage skill?**

The appendices, which occupy pages 41-50. The initiating-coverage skill belongs to the equity-research plugin in Anthropic's anthropics/financial-services repository, and its Task 5 (Report Assembly) produces the final Word report. Phase E of that task has Claude use the DOCX skill to add two parts, each under a level 1 heading. "Data Sources & References" lists all the sources used throughout the report. "Additional Tables" holds extended financial projections, detailed assumptions tables, and any supporting tables that didn't fit in the main sections.